"self-test passed" is the ending to look for when checking the sequence-profiling script in a new environment for the first time. The command that should produce it is:

```
python3 "${CLAUDE_SKILL_DIR}/scripts/sequence_profile.py" --self-test
```

This script belongs to binder-gauntlet, Anthropic's skill for checking designed protein binders, published in the anthropics/life-sciences repository. Beyond that first check, the skill directs Claude to apply `sequence_profile.py` to the design shortlist in each round, so that the motif rules are not worked out afresh.